Before a client meeting, a brief on the household can be drawn from three inputs: holdings, the financial plan and the customer relationship management (CRM) system. Anthropic describes this brief as the process distinctive to wealth management and financial advisors. For starting with Claude, it recommends meeting notes, follow-ups, portfolio reporting and client review prep. The guidance comes from "The AI Investment Firm," on the page "Key implementations by strategy."